A payroll software company prototypes its ticket sorter in Python, but the help desk backend is C# and the customer portal is PHP. A developer porting the prototype wants names that line up with Anthropic's ticket routing example for the Claude API, so teammates can compare the versions side by side.

The function in that example is code the developer writes to wrap a call to `claude-haiku-5-5`. It takes the ticket's text as a string and returns the summary and the intent, meaning the category label. Its name changes with the SDK language: `classify_support_request()` in Python, `ClassifySupportRequest()` in C#, and `classifySupportRequest()` in TypeScript, Go, Java and PHP. The ticket argument follows a different split. Python uses `ticket_contents`, PHP uses `$ticketContents`, and TypeScript, C#, Go and Java share `ticketContents`. The C# port is therefore `ClassifySupportRequest()` with `ticketContents`, and the PHP port is `classifySupportRequest()` with `$ticketContents`.